`organization_binding_mismatch` is a `reason` value in `input_transformations`, the Claude Messages API response field that reports replayed thinking blocks that failed a check (beta header `thinking-binding-controls-2026-08-01`). It means that the thinking block was sent by another account. The reason applies to blocks from Claude Fable 5.2, Claude Mythos 5.2, Opus 5.6, Sonnet 5.5+ and Claude Haiku 5.5. It is distinct from `prefix_binding_mismatch`, which signals changed history, and a block dropped for this reason is not billed.